The internal sheet produced by the quoting chain of Anthropic's Claude for Manufacturing plugin records the basis of every operation's hours. Each operation names one of four origins: a current routing, closed-job actuals, the design, or first principles. It also shows the spread and how far two sources disagree. Actuals that look like backflushed standards, rather than hours really recorded, are flagged and are never ranked above the design. None of these hours, ranges or basis labels appear on the quote that goes to the customer.